To connect what an MCP server received with the Claude API's own trace, read the incoming `traceparent`. It refers to the span that the API recorded for the message, such as a `tools/call`, `tools/list`, or `initialize` request, and notifications are covered as well. That span is called the MCP client span. API tracing added it on December 15, 2026, for both Managed Agents sessions and the Messages API.